**On-call runbook: 400 errors on schema-bearing requests to Claude Opus 5.6 or Claude Sonnet 5.6**

**Applies to:** requests that use structured outputs, meaning a JSON schema in `output_config.format` or a tool marked `strict: true`, sent to Claude Opus 5.6 or Claude Sonnet 5.6.

**Suspect:** a schema keyword that JSON Schema does not define. These two models answer such a request with a 400. Typical offenders are `nullable`, which belongs to OpenAPI, and custom keywords like `x-order`.

**Step 1. Inspect the schema as sent.** The keyword may not appear in any hand-written JSON, so log the final schema from the outgoing request.

**Step 2. Trace where it came from.** Three origins are worth checking:
- `json_schema_extra` on a Pydantic model in Python code
- `.meta()` on a Zod schema in TypeScript code
- a tool schema supplied by an MCP server

Do not expect the Claude SDKs to have filtered these out. They leave such keywords in strict tools and in raw schemas.

**Step 3. Fix it.** Remove custom keywords. Rewrite `nullable` in JSON Schema terms. A plain field becomes a type list:

```json
{"type": ["string", "null"]}
```

Where the field also uses `enum`, `const` or `allOf`, write an `anyOf` that includes a null branch:

```json
{"anyOf": [{"type": "string", "enum": ["open", "closed"]}, {"type": "null"}]}
```

**Step 4. Resend.** Confirm that the request now succeeds, then apply the same edit wherever the schema is generated so that the keyword does not return with the next deploy or the next fetch from the MCP server.